An application that wants the output of the `/usage` command as data can read it from the assistant message carrying the result. In the TypeScript Agent SDK, that `SDKAssistantMessage` has a `usage_report` field, and the value in it has the type `SDKUsageReport`. Importing the type from `@anthropic-ai/claude-agent-sdk` takes version v0.3.273 or later. Code that depends on its fields should allow for change, because the type is marked experimental and its shape isn't fixed.